**Is my proxy buffering? My Claude Managed Agents stream shows no reply text for a while, then a full paragraph lands at once.**

That pattern matches the default behavior, so the proxy may well be innocent. On a Claude Managed Agents session stream (beta), response text is delivered in buffered `agent.message` events. The session emits each of them only once the model request that produced it has completed, which means no text reaches you while the model is still generating.

If you need to show text during generation, the feature to use is previewing responses with event deltas. Without it, plan your interface around complete messages that appear after each model request finishes.